**Reference card: three AWS-related names and their OpenTelemetry support for Claude**

Claude is offered under three platform names connected to Amazon's cloud. Each has its own entry for OpenTelemetry, the vendor-neutral standard that the Claude API and the Anthropic SDK use to trace requests as sequences of spans (individual steps such as a model request or a tool use).

**Claude Platform on AWS.** OpenTelemetry is available for both the Messages API and Managed Agents, on all models. This matches the Claude API exactly, and Claude Models on Google Cloud (Anthropic managed) has the same pair of entries.

**Amazon Bedrock.** OpenTelemetry is available for the Messages API on all models. No Managed Agents entry is listed.

**Amazon Bedrock (bedrock-runtime).** This counts as a platform distinct from Amazon Bedrock, yet its OpenTelemetry support is identical: Messages API tracing on all models, with Managed Agents absent from the list.

**Reading the card by need.**

- *Tracing Messages API requests:* all three names qualify. The Messages API is the one API with the status "Available" across all seven platforms that list OpenTelemetry, a set that also includes the Claude API, both Google Cloud offerings, and Microsoft Foundry, and no model is excluded on any of them.
- *Tracing Managed Agents sessions:* Claude Platform on AWS is the only AWS option with that support listed. Switching between the two Bedrock entries adds nothing, because both name the Messages API alone.